**A push reminder that fires on files nobody wrote**

Ravi's homemade check runs a bare `git status` when Claude finishes and flags anything it lists. It keeps telling Claude to commit files under `.claude/` that have nothing to do with the task.

The reference Stop hook script for Claude Code self-hosted runners avoids this. A Stop hook runs when Claude finishes responding, and self-hosted environments are in public beta on Team and Enterprise plans. The script looks for staged, unstaged or untracked changes in the project directory like this:

```sh
d="$CLAUDE_PROJECT_DIR"
s=$(git -C "$d" status --porcelain --ignore-submodules=dirty -- . ':(exclude).claude/' 2>/dev/null)
```

If `$s` is non-empty, it prompts Claude to commit and push. The `':(exclude).claude/'` pathspec leaves out that directory entirely. Operator-seeded settings live there, along with runtime state the CLI writes, such as the scheduler lock, worktrees and routine state, and neither is work that Claude needs to push.